"AI Fluency for creative work" is a course on Claude Academy for creative professionals. It helps them develop AI fluency, with the aim that their choices about using AI in a creative practice are intentional and driven by analysis. Alongside that decision-making skill, the course is concerned with protecting the qualities that make a creator's work their own.